An insurance-quoting startup syncs Claude activity into a data warehouse and saves its place after every batch. Whenever the credential changes, a script wipes the saved position and downloads everything again, because the developer assumed a bookmark dies with the key that produced it.

That reset is unnecessary with the Compliance API. The saved position is a pagination cursor, the marker that lets a client continue through a list of results. Cursors are scoped to the organization and not to the key, so one stored before a key rotation is still valid after it.

The sync can keep its cursor untouched. The developer creates a new key with the same scopes, switches the job to it, and resumes `GET /v1/compliance/activities` from the stored cursor. After verifying that the job succeeds, she deletes the old key.